**Sending a `user.message` event under your own span in C#**

When C# code sends a `user.message` event to a session through the beta namespace of the Anthropic C# SDK, the call can be placed under a span that the application names itself. The SDK's OpenTelemetry span then nests inside the application's span.

```csharp
using System.Diagnostics;

var source = new ActivitySource("MyService");

using (source.StartActivity("summarize_issues"))
{
    // parameters holds a user.message event.
    await client.Beta.Sessions.Events.Send(session.ID, parameters);
}
```

The type that creates the parent span is `ActivitySource`, imported from `System.Diagnostics`.